The approval page in signing in with Claude (beta) is shown by Claude and tells the user who is asking and for what. It displays the app's name and the requested details: an identifier for the user's account, along with the email address and name if the app requests them. After the user approves, the browser returns to the developer's server. The app receives those details, and it never receives the user's Claude credentials.